**Q: I'm charting when our Cowork scheduled tasks fire, using `created_at` from the Claude Compliance API's remote sessions. Any catch?**

There is one: `created_at` records when the session began, which isn't necessarily when a run happened. A cloud run of a Cowork scheduled task can start a new session or continue an existing one. Suppose a session began on June 28 and a later run continues it. The session still shows June 28, and your chart has no point for the later run.

The `scheduled_task_id` field doesn't fill the gap, because a run that continues a session leaves that value unchanged. It keeps naming the task whose run started the session, or stays `null`. This applies to `GET /v1/compliance/apps/sessions/remote`, available only to Claude Enterprise organizations.